**I belong to both a staging and a production workspace, and I've been hunting around the Claude Console for a way to flip between them. What am I missing?**

Look for the workspace picker in the sidebar of a page that belongs to a workspace. In the Claude Console, open such a page first. The Files page at `platform.claude.com/files` is one example. Then use the picker in the sidebar to choose the workspace you want, such as staging or production.

Switching is separate from creating and managing workspaces, which happens on the Workspaces page at `platform.claude.com/settings/workspaces`.